Each month, finance analyst Greta exports Claude usage into a spreadsheet and emails the engineers who overspent, weeks after the money is gone. She asks the platform team for limits that hold while people work.

The Claude apps gateway, which routes developers' Claude requests, provides them through the `admin` block in `gateway.yaml`. Adding it enables `/v1/organizations/spend_limits`, which mirrors the Anthropic Admin API, and per-developer spend enforcement on `/v1/messages`. Omitting the block disables both.

```yaml
admin:
  write_keys:
    - { id: terraform, key: "${GATEWAY_ADMIN_WRITE_KEY_TF}" }
  read_keys:
    - { id: reporting, key: "${GATEWAY_ADMIN_READ_KEY}" }
  admin_groups: [platform-finops]
  blocked_message: request an increase at https://go.example.com/claude-limits
```

Both `write_keys` and `read_keys` hold `{ id, key }` entries, with each key referenced from the environment. No amounts appear in this file: the caps Greta wants are set through the admin API, not in `gateway.yaml`.